**Q: People on my team send me one-line asks like "we need an article about onboarding," and I have to turn them into something a writer can actually use. Does the Content Writer Skills - Automations.app plugin have anything for that?**

It does. The content-brief-builder skill in that Claude marketplace plugin takes a content request and turns it into an editorial brief. Per the plugin's listing, the brief covers six things: the audience, the objective, the constraints, the source needs, the conversion intent, and measurable acceptance criteria. For the onboarding request, that means a brief saying who the article is for, what it should achieve, and how to measure whether the finished piece is acceptable.